Verification failures on all events that were waiting for a checkpoint, right after a downgrade, are what an older verifier produces when it reads progress saved by a newer release. In checks of the beta Access Transparency log, avoid this by duplicating the saved file ahead of the upgraded release's first run. Should you revert, point the older release at the duplicate. The file in question is the `axt-verify` state file, supplied through `--state`.